**Q: I'd like Claude to fill my known fields and add any extra ones it finds useful. Can I set `additionalProperties: true` in a structured outputs schema?**

No. In a schema for the Claude API's structured outputs, `false` is the only supported value for `additionalProperties`. That rules out `true`, and it also rules out giving the keyword a schema such as `{"type": "string"}`. Omitting it isn't an option either: `additionalProperties: false` is required on all objects, nested ones included.

For open-ended extras, declare an array of key and value pairs as one of your properties:

```json
"extras": {
  "type": "array",
  "items": {
    "type": "object",
    "properties": {
      "key": {"type": "string"},
      "value": {"type": "string"}
    },
    "required": ["key", "value"],
    "additionalProperties": false
  }
}
```